A developer building an internal admin console for a construction firm logs each deletion by reading `id` from the response. After an admin removes a team's access rule on a plugin, the log row comes out blank.

Installation settings in the Claude Enterprise Plugins API, which control who can use an organization-owned plugin, have no `id`. The response to `DELETE /v1/organizations/plugins/{plugin_id}/installation_settings/{target}` has `type` `plugin_installation_setting_deleted` and carries the composite key, `plugin_id` plus `target`:

```json
{
  "type": "plugin_installation_setting_deleted",
  "plugin_id": "plugin_01Hq3vX8kZcN2mB7pR4tY9wL",
  "target": { "type": "rbac_group", "rbac_group_id": "rbac_group_01F3xQqQzXyWvUtSrQpOnMlK" }
}
```

That example shows a group target. When the organization-wide setting is removed, `target` is `{"type": "organization"}`. The console should key its log rows on `plugin_id` and `target` together, and read `target.type` to tell the two shapes apart.